**Filling in a planning sheet for EFS customer-owned storage: do I mark the workspace's customer-managed key as "required" or "optional"?**

Mark it optional, and note that Anthropic strongly recommends it. A workspace can use customer-owned storage in Enterprise Frontier Safeguards (EFS, in beta), which keeps its Sealed Safety Data in a bucket in your own cloud account, without a customer-managed key.

Give it a separate line from the bucket's own KMS key. You create that key along with the Amazon S3 bucket, and Anthropic checks it when you test or activate the setup. The customer-managed key is a further consideration, so review what it adds beyond the bucket's KMS key before you decide.